Devin Desktop is the name that Claude Code has used since version 2.1.162 for the editor it previously listed as Windsurf. The rename followed the editor's own rebrand. It was applied in three places in Claude Code: the `/ide` menu, the `/terminal-setup` command and the `/scroll-speed` command, each of which now shows the new name.